Your Google Cloud or Microsoft Foundry account may call a new model by exactly its Claude API ID, the same ID that agents use to name it. A self-hosted Claude Managed Agents server on the `vertex` or `foundry` inference provider still needs an entry when that model is newer than the server's release. In that case, map the Claude API ID to itself in `model_id_overrides`.